**My university just gave us Claude for Education accounts. I assumed a school plan would be a cut-down version with older models. Is that right?**

No. A university-sponsored Claude for Education account gives you access to the newest and most advanced Claude models. It also raises your usage limits, so you get more messages per day than individual plans provide, and it comes with priority access when traffic is high. Keep in mind that your university may have customized some features or set its own policies, so check with its IT department if you want to confirm what applies to your account.